The Trust Portal is where Anthropic directs people for two things: more information about its compliance credentials, and requests for copies of its compliance documentation. For commercial products such as Claude for Work and the Anthropic API, those credentials are a HIPAA-ready configuration (BAA available), ISO 27001:2022, ISO/IEC 42001:2023, and SOC 2 Type I & Type II.